# Design note: making quarterly engagement analysis repeatable in Claude Cowork

Engagement surveys close on the same cadence each quarter, so the analysis in Claude Cowork can be set up once and reused. Four pieces carry it, each holding something different.

**The project holds history.** A team that runs the survey quarterly can create a project from the parent engagement folder. Prior cycles and the team's anonymization rules then stay attached.

**The skill holds method.** The `/org-planning` skill from the Human Resources plugin is meant to be adapted. After finishing one People brief (the one-page summary of themes, quotes, and action plans), the user can edit that skill or save the work as a new one:

```
Make what we've done in this task so far into a skill, or edit the /org-planning skill with my feedback.
```

**The scheduled task holds timing.** It is created by asking Claude or by opening Scheduled in the sidebar. An example request:

```
Set up a scheduled task for every Monday at 9am: if a new export is in People/engagement-<quarter>, run /org-planning against it and write the People brief and action plan to that folder.
```

The task runs weekly although surveys are quarterly, and its condition ties the analysis to the arrival of a new export.

**Sharing holds consistency.** Once customized, `/org-planning` carries the team's anonymization rules, segment thresholds, and action-plan format. Shared with HRBPs (HR business partners) across the organization, it gives every brief the same shape. Leaders get consistent readouts whether a survey ran in Lattice, CultureAmp, or a Google Form.